**What a tracer provider does for the Anthropic SDK**

"Tracer provider" is OpenTelemetry's name for the object that creates spans and hands them to an exporter, the component that sends spans onward. The Anthropic SDK, which can emit a span for each request that it sends, picks up whichever tracer provider your application has registered. No change to your SDK calls is needed. Timing does matter: the registration has to come before the first call that you want traced. In Python the registration looks like this:

```python
from opentelemetry import trace
from opentelemetry.sdk.trace import TracerProvider

provider = TracerProvider()
trace.set_tracer_provider(provider)
```